A courier company's admin console can already display the add-ons and pending tool requests in its Claude Enterprise organization. Now the product owner wants edit, delete and approve actions, and the developer wonders whether the current key will do.

It won't. The console uses a Compliance Access Key with `read:compliance_org_data`, which only reads plugins and connector requests. Writes take an Enterprise Admin API key with the right scope.

In the Plugins API, `write:plugins` is needed to create, change or delete plugins, to change their installation settings, or to change a marketplace's settings. In the Connectors API, approving or denying requests and setting or removing blocks need the write scope for connector requests. A block keeps a connector from being requested.

The Connectors API is in beta for Claude Enterprise, requires `anthropic-beta: ce-connectors-2026-09-16` on every request, and isn't available with HIPAA readiness enabled.